**Beginner question: my code has a switch over a plugin's `reach` and component types. What should the default branch do?**

It should carry on without failing. String values in the Claude Enterprise Plugins API can gain new members at any time. That applies to component types, `reach`, scan fields, a marketplace's `source`, and error codes.

Treat a value you don't recognize as you would any unknown string. An inventory report, for example, could print it as received and move to the next plugin. For an unfamiliar `error_code` in an error response, handle the error the way you handle its HTTP status.